**Q: New to this SDK. How do I pull a daily activity summary for my org, and is activity by user a separate call?**

They are two separate calls, both in the beta organization analytics area of the Anthropic TypeScript SDK.

For summaries, use `summaries.list`, which requests GET /v1/organizations/analytics/summaries and gives you a `BetaAnalyticsSingleDayActivitySummariesPageCursor`. For user activity, use `users.list`, which requests GET /v1/organizations/analytics/users and gives you a `BetaAnalyticsUserActivitiesPageCursor`.

```ts
const summaries = await client.beta.organization.analytics.summaries.list({ ...params });
const userActivity = await client.beta.organization.analytics.users.list({ ...params });
```

Keep the `analytics` segment in the second call. Without it you reach `client.beta.organization.users.list`, a different method that calls GET /v1/organizations/users and returns `BetaOrganizationUsersPage`.